**Outlines only on the floor view**

A floor view that shows machine outlines without figures, together with a message that the layout needs confirming, is what `daily-production-report` produces when nobody's name or role is on record as having confirmed the layout. In that situation every machine row in the saved layout is handled as `proposed`. The trigger is a missing `Confirmed by` value, and the rule comes from the floor layout contract in the claude-for-manufacturing plugin.